**What happens to shell output before Claude reads it**

The bash tool (`bash_20250124`, which needs no beta header) is a client tool in the Claude API. Claude asks for a command in a `tool_use` block, and your application runs it and answers with a `tool_result` block. Between running the command and sending that answer, the application has three jobs.

The first is size. Large outputs cause token limit issues, and the API does not shorten tool results for you: an oversized request is rejected. This Python helper keeps the first 100 lines and reports the total line count:

```python
def truncate_output(output, max_lines=100):
    lines = output.split("\n")
    if len(lines) > max_lines:
        truncated = "\n".join(lines[:max_lines])
        return f"{truncated}\n\n... Output truncated ({len(lines)} total lines) ..."
    return output
```

The second is secrecy. If the output contains credentials or other secrets, redact them before the text goes back to Claude.

The third is honesty about failure. A command may fail, or the session itself may break. In either case the error message becomes the block's `content`, and `is_error` is set to `true` so that the tool call is marked as failed. The block travels in a `user` message and carries the ID of the `tool_use` block it answers:

```json
{
  "role": "user",
  "content": [
    {
      "type": "tool_result",
      "tool_use_id": "toolu_01A09q90qw90lq917835lq9",
      "content": "Error: command did not finish within 30 seconds",
      "is_error": true
    }
  ]
}
```